**Q: Where do official MCP extensions live, and what prefix do they use?**

SEP-2133, the Model Context Protocol (MCP) proposal created on 2025-01-21, placed official extensions in the MCP GitHub organization at https://github.com/modelcontextprotocol/. They are officially developed and recommended by MCP maintainers. Their extension identifiers, which have the form `{vendor-prefix}/{extension-name}`, use `io.modelcontextprotocol` as the vendor prefix, as in `io.modelcontextprotocol/oauth-client-credentials`. Location alone doesn't settle whether an extension is official, because experimental extensions are also maintained within the MCP organization without being officially accepted yet. SEP-2133 is preserved as a historical record of the accepted design, and the current MCP specification is authoritative.